`token_endpoint` and `mcp_server_url` are vault credential arguments in the Anthropic Terraform provider that hold URLs. After you import a credential and run `terraform plan -generate-config-out=generated.tf`, their URLs appear as `null`, because URLs are sensitive values and the generated configuration omits them. The URLs in each imported agent's `mcp_servers` are left `null` for the same reason. Write the real URLs into `generated.tf`, then plan and apply.